**Joining, leaving and listening for events in the Zoom Video SDK for Web**

Initializing the SDK takes a language, assets and options; joining takes a topic, token, name and pass; leaving accepts an optional `end` argument. Every one of those three calls returns an `ExecutedResult`. Subscribing to an event, or unsubscribing from it, takes the event and a callback. According to the navigation guide in the Zoom plugin for Claude (anthropics/knowledge-work-plugins), the object that does all of this is the singleton `VideoClient`.

```js
const client = ZoomVideo.createClient();
client.init(language, assets, options);
client.on(event, callback);
client.join(topic, token, name, pass);
client.off(event, callback);
client.leave();
```